Opening an issue to discuss implementation details is what a would-be contributor is asked to do when interested in one of the features planned for `v1.0` of the Claude Code GitHub Action. Feedback on those planned features is welcomed, and so are ideas for features missing from the list. These invitations come from the maintainers at the end of the "Claude Code GitHub Action Roadmap" in the anthropics/claude-code-action repository.